**I want our integration tests to fail loudly whenever we invalidate thinking blocks, whichever Claude model we call. Is there a strict mode?**

Set `prefix_mismatch_behavior` to `"error"` on every request. Each failure of the prefix check (the comparison of content before a thinking block on models with preserved thinking) then becomes a 400 error you catch in code, instead of a model-dependent result. It needs the beta header `thinking-binding-controls-2026-08-01`. In the Python SDK, pass this to `client.beta.messages.create`:

```python
thinking={
    "type": "adaptive",
    "block_binding": {"prefix_mismatch_behavior": "error"},
},
betas=["thinking-binding-controls-2026-08-01"],
```

Java and PHP spell it `prefixMismatchBehavior`; C# and Go use `PrefixMismatchBehavior`. With thinking off (`"disabled"` or `"between_tools"`), sending the setting is itself a 400 error on every model.